**Access that works at first and then stops**

An agent uses an OAuth token without trouble, the token reaches its expiry, and the access is gone. On a self-hosted Claude Managed Agents server, this is the outcome when nobody has allowed the host of the token endpoint. Allowing that host prevents the loss, since an allowed host is a requirement of OAuth token refresh there.